**Narrowing a refresh is reversible**

An app that once refreshed with fewer permissions through signing in with Claude (in beta) hasn't lost the rest. Its next refresh can recover everything the person approved, limited to what remains switched on for the app. Asking for a subset is allowed, while asking for something the person never approved is not. One parameter controls both directions: send `scope` with a shorter list to narrow, or leave `scope` out to get the full approved set.